How large was the summary? The developer of a music theory tutor wants that number in her logs whenever a long lesson gets condensed, while the tutor's words keep flowing to the student's screen. She isn't sure which field to measure.

With threshold compaction enabled on the Messages API (beta `compact-2026-01-12`, edit type `compact_20260112`), a stream can contain two kinds of delta, and each stores its payload under a different name. A `compaction_delta` holds the summary in `delta.content`. A `text_delta` holds reply text in `delta.text`. Inside a Python SDK event loop:

```python
if event.type == "content_block_delta":
    delta = event.delta
    match delta.type:
        case "compaction_delta":
            print(f"Compaction complete: {len(delta.content or '')} chars")
        case "text_delta":
            print(delta.text, end="", flush=True)
```

The `or ''` keeps `len` working when `delta.content` has no value. Since the whole summary arrives in one `compaction_delta`, the logged length is the full size.